**I'm a bug bounty hunter on Claude Pro with Defense Access. Does my subscription's included usage cover Claude Mythos?**

It doesn't. On the Pro plan, Claude Mythos models are available only with usage credits.

Defense Access in the Cyber Verification Program (CVP) does include Mythos models, starting with Claude Mythos 5.1, so your tier gives you access to them. How that usage is counted is a separate matter: Mythos models follow the same usage rules as Claude Fable models. If you already know how Fable usage works on your plan, expect the same for Mythos. As a Pro subscriber, you'll need usage credits to run it.